By the time a create response arrives for a seeded Claude Managed Agents (beta) session, its opening events have already been checked, stored in the order given, and assigned IDs by the server. Content rules for each event match those of the send events endpoint, as though the events had been posted there right after the session was made. The conditions for sending `user.define_outcome` to an existing session carry over unchanged. All of this describes the handling of the `initial_events` field.